# Style sheet: spelling Claude SDK names correctly in Rust

Several identifiers in the Anthropic Rust SDK (in beta) look alike but differ in hyphens, underscores or suffixes. A Cargo feature is an optional part of the crate, turned on with `cargo add anthropic --features <feature>`. A module is what you import in code, and cloud platform modules come from `anthropic::platforms`.

**Google Cloud.** Write `google-cloud` with a hyphen when you mean the feature and `google_cloud` with an underscore when you mean the module. That pair serves Claude Models on Google Cloud (Anthropic managed). The Google-managed offering is a different client, and `vertex` is its name in both places.

**Amazon Bedrock.** One feature, `bedrock`, enables two modules. Import `bedrock` for `bedrock-runtime` and `bedrock_mantle` for `bedrock-mantle`.

**Names that don't change.** Claude Platform on AWS is `aws` as feature and module. Microsoft Foundry is `foundry` as feature and module.

**Observability.** The feature that emits one OpenTelemetry span per request is `opentelemetry-0_33`: a hyphen first, then an underscore inside the number. The spans go to whichever tracer provider your application registers. Logs take a different route through the `tracing` crate. Add a subscriber such as `tracing_subscriber::fmt::init()` and set `RUST_LOG=anthropic=debug` to see every request and response.

**Beta API features.** Beta request types live in `anthropic::types::beta`, the beta is named as an `AnthropicBeta` value through `add_beta()`, and the call goes through `client.beta()`:

```rust
let question = BetaMessageParam::user("Hello, Claude");
let params = MessageCreateParams::builder()
    .model(Model::ClaudeOpus5_6)
    .max_tokens(1024)
    .messages([question])
    .add_beta(AnthropicBeta::ContextManagement2025_06_27)
    .build();
let message = client.beta().messages().create(params).await?;
```

The date in `ContextManagement2025_06_27` follows the name directly, with underscores between year, month and day.